**Q: Managed-auth users plus individual-auth users should equal everyone who used the connector, right? My pie chart doesn't add up.**

They aren't meant to add up. In the Claude API's Get Connector Usage response (`GET /v1/organizations/analytics/connectors`), `managed_auth_distinct_user_count` (users on an organization-managed credential, called Enterprise Managed Auth) and `individual_auth_distinct_user_count` (users on their own credential) are independent counts, not a partition.

A user whose requests that day used both kinds of credential counts in both fields. A user whose requests used no stored credential counts in neither. For the number of distinct users of the connector, read `distinct_user_count` rather than summing the two. The endpoint requires a Claude Enterprise plan and an API key with the `read:analytics` scope.